A marketing agency sets a spending limit on each client's campaign-drafting job, run as a Claude Managed Agents session. Account managers want an email when a job stops at that limit, and today the backend inspects every idle notification to guess which ones concern spending.

A dedicated webhook type exists: `session.budget_reached`. Anthropic sends it when a session reaches its budget and pauses. Subscribe your HTTPS endpoint to the type in Console under Manage -> Webhooks, then fetch the session named by `data.session_id` to compose the email.

The event fires at most once for each budget value. A session left paused at the same budget produces no second event, while a changed budget is a new value that can produce its own. An endpoint can still receive duplicate deliveries of one event, so dedupe on the top-level `id`.